**How do I wait for Zoom Windows SDK auth with a timeout without blocking callbacks?**

Use non-blocking `PeekMessage()`, the pattern the Zoom plugin's Windows message loop guide recommends for checking conditions or implementing timeouts. Each pass drains the message queue so SDK callbacks get dispatched, checks elapsed time with `std::chrono::steady_clock`, and sleeps 100 milliseconds to avoid spinning the CPU. The guide's example returns false after 30 seconds:

```cpp
bool WaitForAuthentication() {
    auto startTime = std::chrono::steady_clock::now();
    while (!g_authenticated && !g_exit) {
        MSG msg;
        while (PeekMessage(&msg, NULL, 0, 0, PM_REMOVE)) {
            TranslateMessage(&msg);
            DispatchMessage(&msg);
        }
        auto elapsed = std::chrono::duration_cast<std::chrono::seconds>(
            std::chrono::steady_clock::now() - startTime).count();
        if (elapsed >= 30) {
            return false; // Timeout
        }
        std::this_thread::sleep_for(std::chrono::milliseconds(100));
    }
    return g_authenticated;
}
```